The cease-desist and takedown skills belong to the `ip-legal` plugin in Anthropic's claude-for-legal repository. With cease-desist, a user drafts a cease-and-desist letter (C&D) or triages an inbound one, and the skill routes the letter through the practice's approval matrix, its record of who approves sending each letter type, before anything is sent. The takedown skill covers three DMCA documents: a notice, a response to a takedown the practice has received, and a counter-notice.